# The `speed` parameter

`speed` is an optional Claude API parameter that sets the inference speed mode for a request. It takes `"standard"` or `"fast"`, and `"fast"` enables high output-tokens-per-second inference. Some models require the `fast-mode-2026-02-01` beta header when `speed` is `"fast"`, so the requirement should be checked for the model in use. The beta `POST /v1/messages/count_tokens` endpoint lists `speed` among its body parameters.

```json
{"speed": "fast"}
```